Trusting where a skill or plugin comes from remains necessary in a Claude Enterprise organization, even when the item has been scanned without problems. The scan looks for one kind of risk, the misuse of access, and a clean result shows only that such misuse wasn't found. A skill or plugin with that result might be unsafe in some other way. The clean result is the pass in skill and plugin security scanning.